**`computerUseEnabled`**

`computerUseEnabled` is a Boolean Claude Desktop policy key for Team and Enterprise administrators. It isn't set by default and requires Claude Desktop version 5.1231.0 or later. Setting it to false turns off computer use on that computer for every account. It works in one direction only, because true doesn't turn computer use on. On Windows, it is set as a DWORD value of 0 under `HKEY_LOCAL_MACHINE\SOFTWARE\Policies\Claude`.